Four small control failures turned up in the inventory process at Andre's furniture company. None looks alarming alone, and as SOX program manager he must decide whether to raise the matter higher.

The audit-support skill in Anthropic's finance plugin (knowledge-work-plugins repository) gives four indicators of a significant deficiency, one less severe than a material weakness yet meriting attention from those charged with governance. The deficiency could result in a misstatement that is more than inconsequential but less than material. The likelihood of a material misstatement is more than remote but less than reasonably possible. The control is a key control and compensating controls do not fully mitigate the deficiency. Or individually minor deficiencies together represent a significant concern.

Andre's four failures should be weighed against that last indicator. The skill says qualified financial professionals should review such assessments.